Priya runs IT at a logistics firm whose staff sign in through Okta and have no Google accounts. Before she rolls out Claude Desktop on 3P with Google Cloud's Agent Platform (formerly Vertex AI), she wants to know how an Okta login becomes access to Google Cloud.

In-app Workforce Identity sign-in fits, because users sign in with their corporate identity and need no Google identity. It works in three steps:

1. The app runs an authorization-code-with-PKCE flow against the organization's identity provider (IdP) in the system browser.
2. It exchanges the ID token that the IdP returns for a Google Cloud access token at `sts.googleapis.com`.
3. It stores the IdP refresh token encrypted with the operating system's secure storage.

Priya's devices need no per-device preparation, `gcloud` CLI or helper script.